Turning off a Claude connector's toggle stops Claude from using that connector in the current conversation. The toggle is reached by selecting **+** in the message box. Outside a project the effect reaches further: the connector, which links Claude to an outside app or service, is also off in the user's new chats until the toggle is turned back on.